**Do not end `messages` with a half-finished assistant turn**

Ending a Messages API request with an incomplete assistant turn makes it a prefill, something Claude 4.6 and later models refuse. An agent loop built on the beta advisor tool can fall into this if it appends every response and re-sends after output is cut short. Instead, delete the incomplete turn and try again with more output room, or, provided the turn contains no `tool_use` block, leave it in place and follow it with a new user message. The cutoff is reported as stop reason `max_tokens`, which is also the parameter to raise.